Miriam Volkov, a research analyst, configured her personal Claude account one way, while her employer's Claude Enterprise workspace, which she also uses, is set up differently. Her company has now claimed its email domain, meaning her personal account on that domain will close, and she wants to know whose configuration wins if she carries her data across.

The organization's does. When someone with both a personal account and an existing Enterprise account selects "Bring what you can," the option that moves eligible personal data into the company workspace, any conflict between personal settings and organization settings is resolved in favor of the organization's settings. Miriam should expect the company's configuration wherever the two differ. Moving is permanent, so the data cannot be returned to a personal account later.